**Reviewing pull requests from your own workflow file**

To get Claude's review as pull requests open and change, trigger on `pull_request` with `types: [opened, synchronize, ready_for_review, reopened]`. Grant the job `contents: read`, `pull-requests: read`, `issues: read` and `id-token: write`. Check out the code, then install a review plugin and invoke its skill. The steps below do that with the `code-review` plugin and the Claude Code GitHub Action. Fork pull requests on public repositories get no secrets and therefore no review.

```yaml
steps:
  - uses: actions/checkout@v6
    with:
      fetch-depth: 1
  - uses: anthropics/claude-code-action@v1
    with:
      anthropic_api_key: ${{ secrets.ANTHROPIC_API_KEY }}
      plugin_marketplaces: "https://github.com/anthropics/claude-plugins-official.git"
      plugins: "code-review@claude-plugins-official"
      prompt: "/code-review:code-review --comment ${{ github.repository }}/pull/${{ github.event.pull_request.number }}"
      claude_args: '--allowedTools "mcp__github_inline_comment__create_inline_comment"'
```